**How to Prepare for the Join Call in an Electron Zoom App**

This checklist follows the Join Meeting Pattern example for the Electron Meeting SDK, part of the partner-built Zoom plugin in Anthropic's knowledge-work-plugins repository on GitHub. It covers the preparation around the call to the join/start meeting API, which the app makes through the meeting service.

1. **Check the meeting number.** Validate its format before making the SDK call. The pattern lists this as one of its three operational checks.

2. **Normalize fields by role.** The pattern distinguishes two flows, the attendee flow and the host start flow. Role-specific fields should be normalized for whichever of the two applies.

3. **Set the defaults.** Apply settings defaults for audio, video and share before joining. This instruction carries a condition: it holds when applying those defaults before join is supported.

4. **Confirm authentication.** SDK auth must have completed before the app calls the join/start meeting API. In the pattern's five-step flow, this confirmation is step two and the API call is step three.

Items 1 to 3 come from the pattern's list of operational checks, and item 4 comes from its main flow. The pattern gives explicit timing for three of the four: the meeting number format is validated before the SDK call, the settings defaults go in before join when supported, and authentication finishes ahead of the join/start call. The numbering above is only a convenient working order for the checklist.